dd-meeting-prep, Anthropic's private-equity skill for diligence meetings, includes Revenue & Growth and Competitive Positioning among its question groups for a management presentation. The Revenue & Growth group asks management to walk through revenue by customer, segment and geography, to separate price, volume and new customers as growth drivers, to describe the sales cycle and the win-rate trend, and to name the biggest growth opportunities in the next 3-5 years. The Competitive Positioning group asks who the company loses deals to and why, what its moat is and how defensible it is, and how customers evaluate it against alternatives.